# Pairing session: getting citations to print in a C# Claude API app

Priya had sent a short text document to `claude-opus-5-6` through the C# SDK and wanted each answer to show its supporting passage. She asked Tom where the request-wide citation switch was.

Tom told her to look at the document block. Citations are enabled per document, through a `Citations` property set to a `CitationsConfigParam`. He edited the user message's content:

```csharp
Content = new List<ContentBlockParam>
{
    new DocumentBlockParam
    {
        Source = new PlainTextSource("The grass is green. The sky is blue."),
        Title = "My Document",
        Citations = new CitationsConfigParam { Enabled = true },
    },
    new TextBlockParam { Text = "What color is the sky?" },
},
```

`PlainTextSource` takes the text as its constructor argument, he noted, and the question sits in the same list as a `TextBlockParam`.

Priya then drafted a loop straight over `text.Citations`. Tom stopped her there: a response block that cites nothing has `Citations` equal to null, so the loop needed a guard. They added `?? []`.

```csharp
foreach (var block in response.Content)
{
    if (!block.TryPickText(out var text)) continue;
    Console.WriteLine(text.Text);

    foreach (var citation in text.Citations ?? [])
    {
        switch (citation.Value)
        {
            case CitationCharLocation c:
                Console.WriteLine($"  \"{c.CitedText}\" at {c.StartCharIndex}-{c.EndCharIndex}");
                break;
        }
    }
}
```

She asked what `TryPickText` was for. It hands back the text block when there is one, Tom said, and the `continue` skips every other block type. LINQ gives the same result with `response.Content.Select(b => b.Value).OfType<TextBlock>()`.

Her last question was why the switch had a single case. Their only input was plain text, and plain text documents yield `CitationCharLocation`, which carries `CitedText`, `StartCharIndex` and `EndCharIndex`.